A real-estate listing site has called `claude-opus-4-6` for a while to turn agents' notes into listing data. The developer is tired of patching malformed replies and wants answers that match a fixed JSON layout, but worries that this would force a model upgrade first.

No upgrade is required. Structured outputs, which make Claude's response follow a JSON schema sent with the request, are supported on `claude-opus-4-6`. The full set of supported Opus models is `claude-opus-5-6`, `claude-opus-5-5`, `claude-opus-5`, `claude-opus-4-8`, `claude-opus-4-7`, `claude-opus-4-6` and `claude-opus-4-5-20251101`. The last of these IDs includes a date suffix, while the others do not.

In the Anthropic Python SDK, the developer keeps `model="claude-opus-4-6"`, calls `client.messages.parse()` with a Pydantic listing class as `output_format`, and reads `response.parsed_output`. A later move to `claude-opus-5-6` stays within the supported set.